# How to cancel Claude Pro, Max, or Ultra on the web or in Claude Desktop

These steps are for people who bought a Pro, Max, or Ultra plan on claude.ai, the web version of Claude, or in the Claude Desktop app for Mac, Windows, or Linux. You're free to cancel whenever you like, but the cancellation has to be made on the platform where you signed up. A plan purchased through Claude for iOS or Claude for Android follows its own procedure, not this one.

**Before you start:** find your next billing date. To keep from being charged for another billing period, finish the cancellation at least 24 hours ahead of that date.

**Steps**

1. Log in to your account in a web browser, or open the Claude Desktop app.
2. Look in the lower left corner and click your initials or name.
3. Choose "Settings" from the menu that appears.
4. Go to Settings > Billing.
5. Click the "Cancel" button.

**What happens next**

Your plan doesn't shut off the moment you click "Cancel." The cancellation takes effect when the current billing period ends, and you can go on using Pro, Max, or Ultra up to that point. If you cancel ten days before your billing date, for instance, you still have the paid plan for those ten days, and you are well clear of the 24-hour cutoff.